**Troubleshooting: `claude auth login` does not complete in a Claude Code self-hosted deployment**

*Applies to:* Claude Code self-hosted environments (public beta, Team and Enterprise plans), where cloud sessions run on runners inside your network.

*Symptom:* Interactive `claude auth login` does not finish on a machine with restricted egress. The guided setup, `doctor`'s signed-in mode, and CI dispatch all use this login.

*Likely cause:* The egress rules written for runners and sessions omit `claude.ai` and `platform.claude.com`. That omission is correct. Those two hosts, along with `statsig.anthropic.com` and `*.sentry.io`, appear in some older enterprise network checklists, but the runner doesn't reach them. It fetches feature flags from `api.anthropic.com` and authenticates with the environment secret rather than interactive OAuth.

*Fix:* Leave session-container egress as it is and run the login from a host that is allowed to reach `claude.ai`. The same advice covers the other host-side flow that uses this domain, the one-line installer, which fetches `install.sh` from `claude.ai`. Then check these groups:

1. **Sign-in hosts:** the login goes through `claude.ai`, `claude.com`, and `platform.claude.com`.
2. **Browser resources for a claude.ai account:** the browser loads scripts from `assets-proxy.anthropic.com`, and browser checks from `hcaptcha.com`, `*.hcaptcha.com`, `captcha.claudeusercontent.com`, and `challenges.cloudflare.com`.
3. **Single sign-on (SSO):** the machine running the browser must also reach `api.workos.com` and `sso.claude.com`.
4. **Identity provider settings:** open the SSO settings for Claude in your identity provider and read the redirect URI or Assertion Consumer Service (ACS) URL. If it is on `auth.workos.com`, allow that domain too.